**Scribe transcripts into our own search index, driven by webhooks. Is that a recognized pattern?**

Yes. Among its high-level scenarios for Zoom AI Services Scribe, the `scribe` skill of the partner-built Zoom plugin (`anthropics/knowledge-work-plugins`) describes a webhook-driven ETL (extract, transform, load) pipeline that writes transcripts to your database or search index.

The skill's core workflow supplies the pieces. For batch jobs, you either poll job and file status or receive webhook notifications, and you then persist and post-process the transcript JSON. The skill links to a batch webhook example at `examples/batch-webhook-pipeline.md`, and it points to the plugin's `webhooks` skill for hardening webhook verification.